A student is refactoring a class project with Claude Code in a café when the Wi-Fi fails halfway through an answer. She sees this line and starts copying her original request so she can paste it again:

```text
API Error: Connection lost mid-response. The response above may be incomplete.
```

Pasting isn't needed. Claude Code keeps the output Claude completed and appends this notice instead of discarding the turn, because re-sending the request could run the same tool calls twice. In an interactive session like hers, the recovery is a one-word reply:

```text
continue
```

Had she been running Claude Code in non-interactive mode with `-p`, the word would be the same with one step before it. Once the connection is stable, she would resume the session and then send `continue` to carry on with the turn.